Near 400K became the per-model auto-compact default on most current 1M models in release 0.3.334 of the Claude Agent SDK for TypeScript. Sessions on third-party providers had the change at once, while elsewhere it was rolling out when that version shipped. A developer who wants auto-compact to stay at 1M sets it per model: the field is `autoCompactWindow`, and it goes under `modelSettings`.